**Verbose re-description in Nano Banana 2 prompts**

Verbose re-description, meaning a prompt that restates details the edit leaves unchanged, fights the reference image in Nano Banana 2 (Gemini 2.5 Flash Image), says the QuickDesign skill in anthropics/claude-plugins-community. The skill applies the same principle to Seedance, the video model in its pipeline. A prompt should name only the change in action, state or setting. Its example is "Same person, same outfit, same setting — now without the crystal in mouth".